`CLAUDE_CODE_ENABLE_TELEMETRY` and `OTEL_LOGS_EXPORTER` are what Claude Code needs to export OpenTelemetry events. With export running, each permission decision event carries a timestamp, a verdict of allow or block, and an indication of whether a hook made the decision. Coverage has a gap on builds released before mid-November 2026, version 2.1.309 among them: when a managed hook refuses a direct tool call, those builds write no such record.